**Worked example: a browser batch that fails on its first click**

An application uses the Claude API browser use tool (`browser_toolset_20260801`), running each of Claude's member tool calls in its own browser. In one turn Claude sends three calls: a `left_click` on the element reference `ref_3`, then `type`, then `key`. The reference is stale, so the click fails.

The click's result names the reference and says how to recover:

```json
{
  "type": "tool_result",
  "tool_use_id": "toolu_01D7FLrfh4GYq7yT1ULFeyMV",
  "toolset_name": "browser",
  "is_error": true,
  "content": "Error: ref_3 is stale or not found on the current page. Re-read the page to get fresh references."
}
```

The `type` and `key` calls are skipped, but each still gets a result of its own, carrying that call's ID as `tool_use_id`:

```json
{
  "type": "tool_result",
  "tool_use_id": "toolu_01FkP8rTz6uYh2mNq4LsXw7v",
  "toolset_name": "browser",
  "is_error": true,
  "content": "Not executed: an earlier action in this turn failed."
}
```

Three calls therefore produce three results. Sending back only the click's failure would leave two member `tool_use` blocks unanswered, and the API responds to a member call from an earlier turn with no matching `tool_result` by returning an `invalid_request_error`. Calls that never ran are no exception.

Notice also that `"toolset_name": "browser"` appears on the skipped results exactly as on the failed one. Any result answering a member call must echo that value; leaving it out or changing it gets the request rejected. The reverse holds too: if the same application has another tool outside the browser toolset, results for that tool's calls must not carry `toolset_name`.